**Two agents, one "User Preferences" store, one machine**

Picture two self-hosted Claude Managed Agents sessions that both attach a memory store named "User Preferences" and overlap in time. Each needs `/mnt/memory/user-preferences/`, and the SDK worker `EnvironmentWorker` refuses a work item when something already exists at its store's path. Sharing one host filesystem therefore fails. Running every session in a separate container gives each its own `/mnt/memory/` and removes the collision with no extra handling. That arrangement is called sandbox-per-session.